Marta, a backend developer, created her bug-fix branch so that it tracks `main`, and her git setting `push.default` is `upstream`. She wants Claude Code to push the fix, but she worries that unreviewed commits will land on `main`, so she has been running every push by hand.

Claude Code 2.1.361 (January 6, 2027) addressed this risk. It changed Claude's `git push` to use `push.default=simple` when the user's own value is `upstream`, so a branch that tracks `main` isn't pushed there by accident. Marta can check her installed version with `claude --version`, and on that release she can let Claude push the branch.

When she does want `main` updated, she has to ask for it by name, for example: "Push these commits to `main`."